**Should my PR to anthropic-sdk-python bump the version, add a changelog line or tweak the CI workflows?**

The repository's CLAUDE.md points away from all three, because automation owns those files. Release-please, the tool that opens the release PRs, writes `src/anthropic/_version.py`, `.release-please-manifest.json` and `CHANGELOG.md`. It rewrites them in each release PR, so a manual edit is either overwritten or conflicts with it. Separately, `.stats.yml` and `.github/workflows` are owned by the code generator that builds most of the SDK. Contributors are told to avoid editing those two, since the next codegen push rewrites them and a change tends to conflict.